**The four levels of the Zoom Windows Meeting SDK**

Objects in the Zoom Windows Meeting SDK sit at one of four depths, and the depth tells a developer when the object is used. The Zoom plugin's singleton hierarchy guide (in anthropics/knowledge-work-plugins) describes the levels as follows.

Level 1 holds the root services, which belong to app startup, before any meeting is joined. `CreateMeetingService()` and `CreateAuthService()` are the examples. Level 2 holds controllers, each responsible for one feature domain, and they are used once the meeting has been joined, as in `meetingService->GetMeetingAudioController()`. Level 3 serves specialized sub-features; `boController->GetBOCreatorHelper()` reaches one. Level 4 exists for batch or bulk operations, such as `boCreator->GetBatchCreateBOHelper()`.

The guide's controller tables flag three controllers as having Level 3 helpers. Two are cross-platform: `IMeetingBOController`, obtained with `GetMeetingBOController()`, handles breakout rooms, and `IMeetingAICompanionController`, obtained with `GetMeetingAICompanionController()`, handles AI Companion features. The third is Windows-only: `ICustomImmersiveController` manages immersive view and scenes, comes from `GetMeetingImmersiveController()`, and has one Level 3 helper. The guide also lists the Windows-only `IZoomRealNameAuthMeetingHelper`, for China real-name authentication, which `GetMeetingRealNameAuthController()` returns.

Whatever the feature, the guide says the usage is identical. First the code navigates to the controller singleton, then it registers an event listener in the observer pattern, and finally it calls methods:

```cpp
IMeetingAudioController* audioCtrl = meetingService->GetMeetingAudioController();
audioCtrl->SetEvent(new MyAudioEventListener());
audioCtrl->MuteAudio(userId, true);
```